Before trusting a green check mark, the maintainer of a fantasy football draft advisor wants to watch the test go red once. The test covers preserved thinking's prefix check on the Claude API, which invalidates a thinking block when earlier content changes.

The session runs through the app's own code against a model with preserved thinking, such as `claude-opus-5-6`. Every request carries the beta header `thinking-binding-controls-2026-08-01` and this setting:

```json
{
  "thinking": {
    "type": "adaptive",
    "block_binding": {
      "prefix_mismatch_behavior": "drop_block"
    }
  }
}
```

`"drop_block"` makes the response list every invalid block instead of stopping at the first. The maintainer then breaks the prefix deliberately, for instance by adding a `system` prompt on the third request only. The response's `input_transformations` array should now list the thinking blocks that sit after the change. If it lists none, the next thing to verify is that the history holds a thinking block at all.